An engineering lead at a small startup wants concrete examples of where an AI coding helper fits into a team's week, beyond answering occasional questions.

Dust, a European startup building an AI agent platform, uses Claude Code in three ways, according to Anthropic's case study. Its engineers treat it as a day-to-day coding partner. It also runs as a GitHub Action that reviews pull requests (PRs), and it gives the team a way to turn well-scoped tasks into ready-for-review PRs. One Dust engineer went further and built a skill that pulls company context from Dust mid-session. The case study lists Claude Code as one of the tools driving a shift in which Dust engineers give more attention to architecture, product judgment and quality.